Shell, scripting and CI/CD (continuous integration and continuous delivery) workflows that run through the `sup` command-line tool have a dedicated entry in the Claude marketplace. Its listing describes the contents as "Preset CLI skills for explicit shell, scripting, and CI/CD workflows driven by the `sup` CLI." The plugin that carries this description is named Preset CLI Skills.